# Skills as review guidance in Code Review

A skill keeps its guidance for Claude Code in a `SKILL.md` file, which has frontmatter (fields such as `description`) and a body. Code Review, which reviews pull requests, can follow that guidance when the root `REVIEW.md` names the skill on a line of its own:

```markdown
@.claude/skills/api-review/SKILL.md
```

The path starts at the repository root and takes the form `.claude/skills/<folder>/SKILL.md`, with the skill's folder directly under `skills/`. The line takes effect only when Code Review reads `REVIEW.md` from a protected branch.

A review receives only the body of `SKILL.md`. If `description` states the conditions for using the skill, the review never sees them unless the body repeats them. Scripts, linked files, and `@file` references don't come along either, so any content the review needs from them has to be copied into `SKILL.md`. A link or `@file` reference to a repository file arrives as a plain-text path or a placeholder, and the author should state in words what it points to.

Dynamic parts of the skill stay inert. Code Review doesn't run an injected `!` command, and it puts a placeholder where the whole line or block holding the command stood. `$ARGUMENTS` and other substitutions reach the review exactly as written. The remedy is to write out what the command would supply and to use fixed text for substitutions.

These edits have a cost, because changing `!` commands, `$ARGUMENTS`, or links also alters how the skill works in Claude Code. A team that relies on them should copy the guidance into a file beside `REVIEW.md` and include that file in place of the skill.